**Why no overall grade on my site audit? I wanted something to compare with a competitor.**

The omission is deliberate. The audit checklist in the seo-ai-visibility skill of Anthropic's Small Business plugin tells Claude to give no overall score in the report, for two reasons. A single number invites comparison to a competitor's number that does not exist. It also hides which fix matters. Scoring happens at the level of individual findings instead: each one is rated on impact and effort and ranked by impact first. Five findings appear in the body of the report and the rest go in an appendix.